A 400 error greets a developer at a sports-statistics platform each time she tries to record a broadcaster's own encryption key against that client's account. The contract was signed yesterday, and nothing else has been done yet.

She is calling the data controls API (beta), which sets an end customer's own key and bucket on their user profile under Enterprise Frontier Safeguards (EFS, in beta) on Claude Models on Google Cloud (Google managed). Two conditions must be met before either value can be set:

1. The broadcaster proves that it owns the Google Cloud project holding the key or bucket.
2. Anthropic approves the broadcaster as an end customer.

Until both are done, setting a key or a bucket returns a 400 error. The platform's Anthropic account team provides the full steps, and asking for them comes first.